Timing data for a Claude-powered code review bot is saved as `duration` and `num_tools`, and the report's performance columns ignore both. The developer also wants to display how many files each review touched.

The full viewer in the `/claude-api build-eval` layout reads side-channel perf keys (per-case performance measurements) by exact name and renders these as its default columns:

```
latency_s
tool_calls
web_searches
usage: {input_tokens, output_tokens,
        cache_read_input_tokens, cache_creation_input_tokens}
```

Renaming the two fields in `results.jsonl` to `latency_s` and `tool_calls` makes them appear. When the runner did not track some defaults, or different per-case fields matter, a `perf_fields` list in `_state.json` declares custom ones. That suits the file count and the untracked `web_searches`, so the table shows what was measured instead of zeros.